A turn in a Claude Agent SDK for Python session may come from a prompt the application submitted, marked `"human"`, or from something injected into the session, such as a background-task notification, a scheduled trigger or a peer message. To tell these apart, code reads the `origin` field of a `UserMessage` or `ResultMessage`, whose type is `MessageOrigin | None`. SDK release 0.2.137 introduced the field and exported `MessageOrigin` together with `MessageOriginKind` and `TaskNotificationOriginSubkind`.

```python
if msg.origin is not None:
    print(msg.origin)
```